A platform engineer at a logistics firm has four jobs on his list this week: pick a message queue, write up why the team chose last month's caching approach, comment on a colleague's proposed design, and sketch a new service from a list of requirements. He wonders whether one tool in Anthropic's Engineering plugin, from the knowledge-work-plugins repository, suits all four.

The description of the plugin's `architecture` skill names exactly these uses. It says to use the skill when choosing between technologies, with Kafka vs SQS as its example; when documenting a design decision with trade-offs and consequences; when reviewing a system design proposal; or when designing a new component from requirements and constraints. Each of his tasks matches one of the four, so he can start each one with `/architecture` followed by the decision or system in question.